A team running a hotel-booking assistant upgrades to the `anthropic` Python SDK 1.x and faces two chores. Dozens of modules build `httpx` objects for the Claude client, and the team's test mocks and tracing tools work by patching `httpx`, while the SDK now sends its traffic through the fork `httpx2`.

One call can stand in for the import edits. Placing `httpx2.alias_httpx()` at the top of the application's entry point is the alternative to rewriting each `import httpx`:

```python
import httpx2
httpx2.alias_httpx()
```

The alias also covers instrumentation and mocking tools that patch `httpx`, such as `respx`, `pytest-httpx`, `vcrpy`, OpenTelemetry and Sentry. Since the entry point imports `httpx2` directly, the project declares `httpx2>=2.0`. Whether to edit imports or use the alias is the team's decision, and the upgrade notes should record which route was taken.